**Folding away parts of a long event list**

A session's event list (sessions are in beta) can run long, and collapsing the nodes that don't matter makes it manageable. Running the `ant` CLI command below on a terminal opens a view built for that, as the default for any Claude API list or retrieve command there.

```bash
ant beta:sessions:events list --session-id session_01...
```

Pressing `/` searches, arrow keys fold and unfold nodes, and `q` quits. This view is called the interactive explorer, and `--format explore` is the way to ask for it by name.